On Monday morning a marketing analyst finds that her plugins from Anthropic's official marketplace no longer load, and she asks whether IT deleted them. IT had set `userPluginMarketplacesEnabled` to `false` in the managed configuration for Claude Desktop on third-party (3P).

With that setting, Claude Desktop hides every marketplace that the organization didn't provision, and it neither installs nor loads plugins from them. Marketplaces registered from a terminal are hidden too, including Anthropic's official marketplace. If the analyst's team needs that marketplace, the administrator has to provision it.

Nothing was deleted. Installed plugins stay on the device and load again when the administrator lifts the setting. Plugins in the organization plugins directory and plugins that users uploaded are unaffected by the key.